Read and Send iMessages is a Claude extension that works with Apple's Messages app on macOS, but it is not an Apple product. Its listing in the Claude marketplace states: "It is not affiliated with or endorsed by Apple Inc." The extension reaches the Messages app through macOS automation features and needs the user's permission to do so.